Counter staff at a car rental chain practised on made-up bookings in Claude Enterprise during a training week. A developer scripts the removal of those practice conversations and assumes that everything produced in them will vanish too.

That assumption is partly wrong. With the Enterprise Admin API key scope `delete:compliance_user_data`, deleting a chat through the Compliance API also deletes the chat's other artifacts, but its code artifacts stay. Claude Docs documents are one example of a code artifact.

The fix needs no extra delete permission. The same scope deletes code artifacts, files, projects, and project documents, so the script should delete the leftover code artifacts as a step of their own. Because the delete scope doesn't cover read endpoints, the key also needs `read:compliance_user_data` if the script looks content up first. Both scopes work only while the Compliance API is on.